**User choices that persist in Claude Code background sessions**

A background session that wakes from idle comes back with the model and effort level that were set for it, a behavior introduced in Claude Code 2.1.143. Permission mode was addressed in that version too. Background sessions started from `claude agents` had been overridden to auto mode; from 2.1.143 they follow the value of `permissions.defaultMode` in settings.json.